**Does Workload Identity Federation work, or does Claude need special setup?**

*Our build jobs already reach other Google Cloud APIs through federation, and a few admins impersonate service accounts. Now we're adding Claude Models on Google Cloud (Anthropic managed). Do we have to go back to key files?*

Key files aren't required. The SDK client for this offering gets its access token from Application Default Credentials (ADC), Google's standard way of locating credentials, and any source that ADC supports works. Workload Identity Federation and service account impersonation are both included.

Configure them as you would for any Google Cloud API. The caller still needs the IAM permission for the request, or Google Cloud returns an HTTP 403 error. You can confirm ADC is working with `gcloud auth application-default print-access-token`.